`getContextUsage(opts?)` on the TypeScript Agent SDK's `Query` object returns an `SDKControlGetContextUsageResponse`, which breaks down the session's context window usage by category, skill and tool. With the default `detail`, the response includes the data that the `/context` command shows in an interactive Claude Code session. Those figures are computed with token-counting API requests that don't appear in the message stream. The `detail` option requires Agent SDK v0.3.257 or later.

```typescript
getContextUsage(opts?: {
  detail?: 'summary' | 'full';
}): Promise<SDKControlGetContextUsageResponse>;
```